# Comparing the three naming patterns among the Salesloft tools for Claude

The Salesloft integration for Claude, listed on the Claude marketplace, names 14 tools. Their names follow three patterns: five begin with `search_`, seven end in `_by_id`, and two begin with `current_`. The table sets the first two patterns side by side, grouped by the subject in each name.

| Subject | Search tool | By-ID tool or tools |
|---|---|---|
| Accounts | `search_accounts` | `account_by_id` |
| Conversations | `search_conversations` | `conversation_by_id`, `conversation_recording_by_id`, `conversation_transcript_by_id` |
| Opportunities | `search_opportunities` | `opportunity_by_id` |
| People | `search_people` | `person_by_id` |
| Users | `search_users` | `user_by_id` |

Outside the table are `current_team` and `current_user`, which bring the count to 14.

Each of the five search tools has at least one by-ID counterpart. For accounts, opportunities, people and users the pairing is one to one. The people row is the one where the noun changes: the search tool says "people" while the by-ID tool says "person".

Conversations are the exception to the one-to-one pattern. That row holds four tools in total, because the single search tool sits beside three by-ID tools, named for the conversation, its recording and its transcript. Teams appear in only one tool name, `current_team`, and have neither a search tool nor a by-ID tool on the list.